**`send_`, not `send`: session events in the Anthropic Ruby SDK**

`send_` is spelled with five characters, and the last one is an underscore. It is the Anthropic Ruby SDK's method for sending session events to the Claude API. It is reached from an `Anthropic::Client` instance through three steps, `beta`, then `sessions`, then `events`, which gives the complete path below. The underscore is part of the method's name and is no typo.

```ruby
client = Anthropic::Client.new
# full call path: client.beta.sessions.events.send_
```